**Decision Guide: Three Questions Before an Enterprise Claude Code Rollout, Based on Quantium's Account**

Quantium, an AI and data analytics company headquartered in Australia, works with large enterprises on Claude deployments. In a Q&A with Anthropic, its Executive, AI Partnerships, Justin Spratt, described where such rollouts get hard and how Quantium approaches them. His remarks can be arranged as three questions.

**1. Are identity mapping and access controls in place?**
Spratt named governance as the hard part of Claude Code at enterprise scale, and said Claude Cowork gets hard for the same reason. A listed enterprise, he said, can't let an engineer use Claude Code against production data until identity mapping and access controls exist. Smaller organizations have fewer constraints, which he gave as the reason pilots often happen there first. Quantium's focus was on enterprise scale, where he said the change management challenge is greatest.

**2. Was the delivery cycle designed for AI in the loop?**
Clients' existing delivery cycles were not, according to Spratt. He said Quantium was in conversations about enterprise rollouts at scale, and that this work means helping a client redesign how it builds software with AI in the loop. In his view, adoption follows once that strategy work is done.

**3. Where will the agents be built?**
Quantium had moved to building agents natively on the platforms of hyperscalers, the large cloud providers. Spratt named Amazon Bedrock and Google Agent Platform, where Quantium goes to a model garden, the platform's catalogue of models, and deploys Claude models from there. He called the choice partly pragmatic. Enterprises default to whatever cloud they are already in, and hyperscalers are putting real funding behind making agent workloads easy to spin up on their infrastructure.